`ant auth status` includes a warning about overridden credentials. The `ant` CLI has more than one credential source for the Claude API, and an environment variable can override the credentials created by `ant auth login`. When such a variable is overriding the login, `ant auth status` says so, in addition to confirming the logged-in organization and workspace.